The portfolio-rebalance-review skill in Anthropic's Claude for Financial Advisors plugin builds any new saved portfolio as a saved household with this name pattern:

`"{Household Name} — Rebalance Review {YYYY-MM-DD}"`

Saves are dated and accumulate, because the analytics platform is not a system of record and each review keeps the point-in-time data its figures were computed against. Names must be unique among the advisor's saved portfolios and households, compared trimmed and case-sensitively. A second run on the same day therefore takes a short distinguishing suffix.